Claude Haiku 3 (`claude-3-haiku-20240307`) outlasted Claude Haiku 3.5 (`claude-3-5-haiku-20241022`): the first was retired on Apr 20, 2026, the second on Feb 19, 2026. Claude Sonnet 3.7 (`claude-3-7-sonnet-20250219`) also went on Feb 19, 2026, and Claude Opus 3 (`claude-3-opus-20240229`) on Jan 5, 2026. The dates hold for the Claude API, Claude Platform on AWS, Claude Models on Google Cloud (Anthropic managed) and Microsoft Foundry. Amazon Bedrock and Claude Models on Google Cloud (Google managed) set their own schedules.